# Troubleshooting scripted Claude Code runs

These entries apply to `claude -p "prompt"`, which runs Claude Code a single time and then exits, as in CI jobs, git hooks and shell loops.

**One iteration exits with an error and prints neither `OK` nor `FAIL`.** Consider this batch:

```bash
for file in $(cat files.txt); do
  claude --bare -p "Migrate $file to the new logger API and commit. Reply OK or FAIL." \
    --allowedTools "Read,Edit,Bash(git add *),Bash(git commit *)" \
    --permission-mode dontAsk \
    --max-turns 20
done
```

Claude replies `OK` or `FAIL` when a run finishes, while a run that hits the turn limit ends in an error, so check for that. To catch such problems cheaply, try three files, correct the prompt, then run the remainder.

**A hook passed with `--settings` does nothing.** Look for `--bare` on the command line. Hooks supplied that way don't run in bare mode, so drop `--bare` for any run that needs them.

**The run lacks instructions or an MCP server.** Pass in what it needs explicitly with `--append-system-prompt`, `--mcp-config` or `--settings`.

**The script struggles to parse the output.** Add `--output-format json` to receive a single result object. If you want events while the run is in progress, use `--output-format stream-json` with `--verbose`.

**Auto mode blocked several actions, yet the run never paused.** This is expected. Auto mode, which lets commands run without individual approval, is enabled for `-p` with `--permission-mode auto`. In a non-interactive run each classifier block denies just that action and Claude carries on; repeated blocks don't pause things as they do in a terminal. Check how the thresholds apply there before depending on it.